**Q: We run one service on the Claude Messages API and another on Claude Managed Agents, and both need our inventory lookup tool. Can they share the same plumbing?**

The wiring differs between the two products, so plan on a separate adapter for each. With the Messages API, the tool definition goes in the `tools` parameter of the request, and after running the lookup your code sends the outcome back as a `tool_result` block. With Managed Agents, the tool is declared on the agent, with `type` set to `"custom"`, and each call Claude makes to it reaches you as an `agent.custom_tool_use` event. Your Managed Agents service therefore listens for that event, while your Messages API service builds `tools` arrays and returns `tool_result` blocks.